**Compliance API Security posture activities have microseconds in `created_at`. Do I lose that precision when I convert them to OCSF?**

Only in `time`. Under Anthropic's mapping to the Open Cybersecurity Schema Framework (OCSF) 1.6.0, `time` is the RFC 3339 `created_at` converted to milliseconds since the Unix epoch and truncated to a whole number. The full string survives in `metadata.original_time`, copied unchanged. A third attribute, `metadata.logged_time`, comes from your side: it is the moment you stored the activity (`stored_at`), also in epoch milliseconds.

```json
{
  "time": 1794495872517,
  "metadata": {
    "original_time": "2026-11-12T15:04:32.517208Z",
    "logged_time": 1794495910000
  }
}
```

Here `.517208` seconds becomes the trailing `517` in `time`.